Two people can report the same crash in entirely different words, and a support lead has noticed that his single search query often misses the earlier report. He wants a pattern for searching more widely.

The dedupe command in the anthropics/claude-code repository, the file `.claude/commands/dedupe.md`, lays one out. Its first step is an eligibility check that stops the work for closed issues, issues that need no deduping, and issues already carrying Claude's duplicates comment. Once an issue passes, Claude uses an agent to view the GitHub issue and asks that agent to return a summary of it.

Claude then launches 5 parallel agents to search GitHub for duplicates. The command tells Claude to have them use "diverse keywords and search approaches", so the hunt does not rest on one phrasing of the problem.